The AWS Transform plugin for Claude works by connecting to the AWS Transform MCP server. Over that connection it runs assessments, generates migration plans, and executes transformations. Every stage includes human-in-the-loop checkpoints, which are points where a person takes part in the process as the migration proceeds.